The toggle labeled **Compliance API** works in both directions: an organization uses it when setting up Anthropic's Compliance API and uses it again to disable the API. Flipping it off carries a warning. Any activity and any transcripts that go uncaptured during the off period are unrecoverable, even after the toggle is on again. A Claude Console organization with Enterprise Frontier Safeguards is an exception, since it can't turn the API off itself.